A documentary studio's fact-gathering tool runs about 1,000 research jobs a month on Claude Sonnet 5.5, and producers ask whether Claude Opus 5.5 would be worth paying for.

Anthropic measured both on the Messages API with DeepResearch Bench II, a rubric-graded research benchmark, on November 3, 2026. Across the 44 tasks that every setting answered and the judge fully graded, Claude Sonnet 5.5 at `high` effort scored 57.2% for $1.13 USD per task. Claude Opus 5.5 at `medium` scored 59.6% for $1.68 USD. The lead is 2.4 points, with a 95% interval of 1.0 to 3.8, at about 1.5 times the cost.

At those rates, 1,000 jobs cost $1,130 USD versus $1,680 USD in model tokens. The lead covers only the 44 tasks, so the studio should run both models on its own jobs and compare cost per completed task.